A bride using a wedding-planning assistant had one message declined, typed "never mind, what about florists?", and was declined again. The app, built on `claude-sonnet-5-6`, appends each new message to the full history.

The florist question isn't the likely cause. On the Claude API, adding turns to a conversation that still contains the declined turn usually returns another refusal (`stop_reason: "refusal"`), just as resending the same request to the same model does. If the app manages its own history, it can remove or rephrase the declined turn, or clear the history, before sending more.

If the conversation lives in a message thread, start another thread after the refusal. The SDK's thread helper does this automatically. One exception to that rule covers a declined summary, where safeguards refused the compaction call that writes a summary.